Having just added an outside-key configuration to his employer's Anthropic organization, Dmitri, a DevOps engineer at an architecture firm, has a question. Can he check the configuration against the firm's own key management service?

Anthropic's beta Organization API provides Validate External Key for that check. It validates an external key config against the customer's KMS, meaning the key management service on the customer's side. Dmitri sends a `POST` to the config's path with `/validate` on the end:

```
POST /v1/organizations/external_keys/{external_key_id}/validate
```

He replaces `{external_key_id}` with the ID of the config he wants checked. Validation is its own endpoint, separate from Create External Key (`POST /v1/organizations/external_keys`) and from Update External Key, so he calls it directly on an existing config.